Before approving a new tool for the marketing team, an IT administrator named Farida likes to write down which outside address it talks to. A colleague has asked to install a plugin that brings search ad data into Claude, and Farida wants the connection details for her software inventory.

The plugin is Windsor.ai for Search Ads, made by Windsor.ai and listed in the Claude marketplace. Among the items it includes is one connector, named Windsor Search Ads, and that connector connects to `mcp.windsor.ai`. A connector is the piece that links Claude to an external service. The plugin reports on and manages Google Ads, Microsoft Ads (Bing Ads) and Yahoo! JAPAN Ads through Windsor.ai, so Farida's entry can read: connector Windsor Search Ads, address `mcp.windsor.ai`, maker Windsor.ai.